**Re-importing a project and folder access in Chat**

Re-importing a project into Claude Desktop on third-party (3P) does not make the project's folder readable in Chat; only adding the folder to the project does that. The same holds after a cleanup. Suppose you remove the import under **Import history** in **Settings > Import & export**, or delete the project, and later import from claude.ai again. The new project reuses the same folder as before, and you have to add that folder to the new project again before Claude can read it in Chat.